**The Problem Ideation Document and its first page**

Anthropic's bio-research plugin includes a scientific-problem-selection skill, and one of that skill's reference files, `01-intuition-pumps.md`, is titled Intuition Pumps for Scientific Problem Ideation. An intuition pump is a systematic prompt that helps a scientist generate research ideas. The file's method rests on the problem choice framework of Michael A. Fischbach and Christopher T. Walsh, set out in "Problem choice and decision trees in science and engineering" (Cell, 2024).

The Intuition Pumps skill tells Claude to finish by producing a 2-page Problem Ideation Document. Page 1 presents the Core Idea, and Page 2 holds the Critical Analysis.

Six items make up Page 1. The Title is a concise project name. The Question states the biological question being asked. The Approach explains how that question will be answered. What's Novel names the unique angle, and Why It Matters describes the potential impact. The last item, Intuition Pump(s) Used, records which prompt or prompts led to the idea.

Two of these items carry specific requirements. The Approach has to classify the project twice: first as perturbation, measurement or computation, and then as logic or technology. In the skill's framework, measurement logic means a novel application of existing measurement tools, while measurement technology means a new measurement capability. Why It Matters expresses impact in one of two ways, either as generality × learning or as technology development.